A consultant is loading a client's token transfers into TRES Finance and has no figures for their worth in ordinary currency. He noticed that an earlier upload error listed many missing columns but never mentioned that one, and he wonders whether to delete it from the file.

The column in question is `Fiat Value`, column L of the TRES Finance bulk transaction upload CSV. The tres-upload-tx-header-validation skill, part of the TRES Finance plugin for Claude Code, describes it as the one optional column, and it does not appear in the "Missing required column(s)" error. The skill still says to include `Fiat Value` in the header so that the template stays aligned. Its cells may be left blank. The consultant therefore keeps the heading in column L, between `Amount` and `Fiat Currency`, and leaves the cells beneath it empty.